**v2 of our Claude summarizer is ready. All leadership asks is "is it better than v1?" Which grader answers that?**

Pairwise blind comparison. For each test input, a judge model reads the input along with two candidate outputs, typically one from the current system and one from a baseline, and picks the better of the two. In your case those are the v2 and v1 summaries. You can hand the judge a short rubric to guide the pick, though that part is optional.

It is the natural fit whenever the question is inherently comparative, as with v1 versus v2 or a migration from one model to another. The result is a win rate rather than an absolute per-case score; if you need the latter, use a pointwise rubric, where a judge scores one output at a time.